The 1–3 AM local window is the period to avoid when a scheduled deployment in Claude Managed Agents (beta) must never skip or repeat an execution. These deployments start agent sessions by matching cron to wall-clock time, so a nonexistent time on a spring-forward day is not triggered and a repeated time on a fall-back day fires twice. Placing the schedule outside the window prevents both. Using UTC is the other recommended option.